A result measured on one Claude model is not assumed to transfer to another. If a prompting technique names Claude Opus 5 and your application runs on Claude Sonnet 5.5, run your own evaluations on the technique before adopting it. Techniques that mention no particular model apply across current Claude models, Claude Haiku 4.5 and Claude 4.6 and later models among them. This is the rule for reading the general techniques in Anthropic's "Prompting best practices."